Total failure and diligent work should never produce matching scores, yet in a Claude eval they can. Take one system that studies every input and reports finding nothing, and a second whose runner (the code that executes each case) hits an error every time. Their scores come out identical whenever the grader files a missing response under the same label as an asserted "none". The cause is a grader that treats "no answer" as "negative answer."